Where in a Claude API response does the structured JSON live, and when is it safe to parse? It belongs to the final `text` block, and its values should be fetched by key name, since an object with `city` and `unit` may list them in either order. Parsing comes only after a look at why the response stopped, which matters on Claude Opus 5.6 and Claude Sonnet 5.6 because a schema failure there returns a 200 (a 400 on Amazon Bedrock). The value to wait for is `stop_reason: "end_turn"`.